# Reading the MCP tunnel verification script line by line

Three artifacts make up a Claude Enterprise MCP tunnel release: the Helm chart, the `tunnel-gateway` image (the proxy) and the `tunnel-client` image. Anthropic's release workflow signs all three. Because Helm, Argo CD and Docker don't check those signatures, the operator runs this script, with cosign 3 or later, ahead of each install or upgrade.

```bash
(
  set -- \
    --certificate-identity-regexp '^https://github\.com/anthropics/(mcp-gateway|tunnel)/\.github/workflows/publish\.yml@refs/heads/main$' \
    --certificate-oidc-issuer https://token.actions.githubusercontent.com
  for REF in \
    us-docker.pkg.dev/anthropic-public-registry/charts/tunnel@<chart-digest> \
    us-docker.pkg.dev/anthropic-public-registry/images/tunnel-gateway@<gateway-digest> \
    us-docker.pkg.dev/anthropic-public-registry/images/tunnel-client@<client-digest>
  do
    cosign verify "$@" "$REF" > /dev/null &&
      cosign verify-attestation --type slsaprovenance1 "$@" "$REF" > /dev/null &&
      echo "Verified $REF" || exit 1
  done
)
```

**The `set --` lines** hold the two flags that both cosign calls receive through `"$@"`: the expected signing identity and the OIDC issuer. Should the identity ever change, the MCP tunnel releases page publishes the new `--certificate-identity-regexp` value.

**The `for` list** names each artifact by digest. Replace the placeholders with the `sha256:` digests from the releases page, which also gives the chart version. The registry is the wrong place to copy them from, since an older signed release would pass the signature check too.

**The loop body** makes two checks. `cosign verify` covers the signature, and `cosign verify-attestation --type slsaprovenance1` covers the provenance. An artifact gets its `Verified` line only when both succeed.

**The result** is a count. Three `Verified` lines mean that you deploy by exactly these digests, copying the release to your private registry if you use one. Anything less means that the release isn't deployed.